**Glossary: terms behind domain limits on Claude's web tools**

**Web domain restriction.** A list attached to Claude's `web_search` or `web_fetch` tool that controls which sites the tool can reach. Two APIs on Claude Platform support it. Its status is Available in the Messages API and Beta in Managed Agents.

**`allowed_domains` and `blocked_domains`.** The two fields that hold such a list. The first names the only hosts that a tool can reach, and the second names hosts that are off limits. Both APIs spell the fields identically. Only their position changes: on the tool within a Messages API request, or on the toolset entries of a Managed Agents agent.

**Agent toolset.** The Managed Agents configuration of an agent's built-in tools. Its `web_search` and `web_fetch` entries are where domain lists go. Compared with the Messages API, tighter rules apply here: no more than 64 domains per list, ASCII only, and no path in a `web_fetch` domain.

**Beta header.** A header that lets a developer use experimental features and new model capabilities before they are part of the standard API. The one that Managed Agents requires is `managed-agents-2026-04-01`.

**Google managed and Anthropic managed.** Two separate offerings of Claude Models on Google Cloud, with different availability for this feature. The Google managed offering, like Microsoft Foundry, lists domain restrictions for the Messages API alone, as Available for all models, and shows no Managed Agents support. The Anthropic managed offering lists both APIs, each for all models, with Managed Agents in Beta.